A market-research firm wrote its own job queue: a script starts dozens of agents to gather competitor facts, waits, starts a second wave to compare them, then stitches the output together. The script must stay alive throughout, and the main agent sits blocked.

Dynamic workflows in Claude Managed Agents (beta) cover this pattern. With them on, the agent can write a workflow, a program that runs many agents in phases and combines what they return. The server carries it out in the background as a workflow run, so the agent can keep working or end its turn while the run goes on.

The developer sets `multiagent: {"type": "multiagent_20261001", "workflows": {"type": "enabled"}}` on the agent, adds a `system` prompt line saying when to start a run, and gives the session a budget, since each agent in a run uses tokens. Amazon Bedrock doesn't take this type.